**`client.Beta.Sessions.Events.Send` under an application span (Anthropic C# SDK)**

`client.Beta.Sessions.Events.Send` sends an event to a session. It is reached through the `Beta` part of the Anthropic C# SDK client and takes the session's ID plus `parameters` describing the event, here a `user.message`. Awaiting it within a `StartActivity` block makes the application's OpenTelemetry span the container of the SDK span for that call. The tracer provider needs `AddSource` entries for `"MyService"` and for `com.anthropic.sdk.csharp*`.

```csharp
var source = new ActivitySource("MyService");

using (source.StartActivity("summarize_issues"))
{
    // parameters holds a user.message event.
    await client.Beta.Sessions.Events.Send(session.ID, parameters);
}
```